**Per-user policy stops applying on Windows**

Settings kept in a per-user policy under `HKCU` all stop applying in Claude Desktop for Windows once a particular key lands in machine policy under `HKLM`. They stay unapplied for as long as the key remains there. To keep them working, migrate the whole per-user policy into the machine policy first, after updating devices to Claude Desktop 5.1231.0 or later. The key with this effect is `remoteFileDownloads`, used to limit which files users download from an SSH host or a WSL Code session.